**We've got security checks while Claude Code writes, but what looks at things once a pull request is open? Does it depend on our plan?**

That stage belongs to Code Review, which is available on Team and Enterprise plans. It runs on pull requests as a multi-agent review of both correctness and security, with the full codebase as context.

Code Review pairs with the security-guidance plugin, the in-session layer that has Claude check its own changes for common vulnerabilities and that is available on all plans. The plugin cuts down what reaches the pull request, and Code Review catches what still gets there. In a typical security stack, your static analysis and dependency scanners in CI form another stage alongside these two.